A language-learning app shows dialogues line by line and marks the lines that support Claude's explanation. Testers report that one extra line always lights up beneath the correct one.

The bug is an off-by-one error in reading citations from the Claude Messages API. The dialogue is sent as a custom content document, with one text block per line, so its citations have the type `content_block_location`. In them, `start_block_index` counts from 0 and `end_block_index` is exclusive: it names the position just past the last cited block. A citation with `start_block_index: 0` and `end_block_index: 1` covers the first block only.

Python slices follow the same rule, so the two values can be used unchanged on the list of lines that was sent:

```python
lines = ["Hola.", "Buenos días."]
start_block_index, end_block_index = 0, 1
print(lines[start_block_index:end_block_index])  # ['Hola.']
```